**Test connection proves a reply, nothing about uploads**

**Test connection** in Claude Enterprise Inference hooks sends the AI security server a test prompt and no file frame, which is the type of request used for beta file checks. A returned allow or deny verdict therefore establishes only that the server answered. Two questions stay open after a pass: whether the server inspects file frames, and whether it accepts large request bodies.